**Q: Claude Code says `Usage is paused for your organization`. I figured it was like a weekly limit and I should read up on usage limits. Is that the right move?**

This message has a different remedy. For `Usage is paused for your organization`, the Claude Code error reference directs you to contact Anthropic support. The instructions for getting support are on support.claude.com, at https://support.claude.com/en/articles/9015913-how-to-get-support.

That sets it apart from messages such as `You've hit your weekly limit` or `You've hit your org's monthly spend limit`, which Claude Code's documentation handles under usage limits. If the text says that usage is paused for your organization, go to support.